**Effort support on Amazon Bedrock is per model, right? If Claude Opus 5.6 takes it in Managed Agents, it should take it in the Messages API too.**

That assumption doesn't hold on Amazon Bedrock, where the models supporting the effort parameter (the control for how many tokens Claude spends on a response) depend on the API. Seven models appear only for Managed Agents: Claude Fable 5.2, Claude Mythos 5.2, Claude Opus 5.6, Claude Opus 4.6, Claude Opus 4.5, Claude Sonnet 5.6 and Claude Sonnet 4.6. Claude Opus 5.6 is therefore not listed for effort in Bedrock's Messages API. The mismatch also runs the other way for one model: Claude Mythos 5 has effort listed for the Messages API but not for Managed Agents. All of this concerns Amazon Bedrock, not Amazon Bedrock (bedrock-runtime), which has its own list.